**I'd like Claude Code to act more like a teacher. I dropped a Markdown file into `~/.claude/output-styles/`, but my terminal session hasn't picked it up. Did I use the wrong folder?**

The folder is right, and you need to restart Claude Code. In the terminal, output styles are read at startup, so a style you add or edit mid-session isn't picked up until you restart.

Each Markdown file in `~/.claude/output-styles/` defines one output style, a set of instructions that adjusts how Claude works. A teaching mode is one of the intended uses, along with review modes and adapting Claude Code to work beyond coding. After the restart, select the style with `/output-style` or `/config`.